**Q: Any downside to enabling dynamic workflows on all my Claude Managed Agents, just in case? I figured extra agents come at no added cost inside a session.**

They do cost tokens. Dynamic workflows, enabled with `multiagent: {type: "multiagent_20261001", workflows: {type: "enabled"}}`, let a job split across multiple agents, and every agent in a run uses tokens. For that reason the session needs a budget. When you set one, remember that the amount is in cents, so "500" means $5.

Leave dynamic workflows off for simple jobs, and also when the agent's cost has to be kept down. They belong on work with many pieces, such as cross-checking many sources or repeating one step across many items.